**`txBox="1"`: the text box pattern in the pitch-deck skill**

`<p:cNvSpPr txBox="1"/>` marks a PowerPoint shape as a text box in the XML reference of the pitch-deck skill (Pitch Agent plugin, anthropics/financial-services). The shape has `prst="rect"` geometry and `<a:noFill/>`. Its `<p:txBody>` lists `<a:bodyPr>` first, then `<a:lstStyle/>`, then paragraphs (`<a:p>`) built from runs (`<a:r>`), each with run properties and text in `<a:t>`. New text boxes should be added with python-pptx, so this pattern is meant for targeted edits.

```xml
<p:txBody>
  <a:bodyPr wrap="square" rtlCol="0">
    <a:spAutoFit/>
  </a:bodyPr>
  <a:lstStyle/>
  <a:p>
    <a:r>
      <a:rPr lang="en-US" sz="1400" dirty="0"/>
      <a:t>Text content here</a:t>
    </a:r>
  </a:p>
</p:txBody>
```